# Worked Example: A Subpoena Arrives

This example uses the Litigation Counsel Plugin (`litigation-legal`) from Anthropic's claude-for-legal repository. Suppose an in-house lawyer receives a subpoena that touches an existing matter. In the commands, `[path]` stands for the location of the incoming document and `[slug]` identifies the matter.

**Choose the triage skill.** The plugin has two for inbound items. Had the document been a demand letter, demand-received would apply; it triages merit and options and runs a portfolio cross-check. Because it is a subpoena, the lawyer runs:

```
/litigation-legal:subpoena-triage [path]
```

The skill classifies the subpoena, analyzes its scope, burden and privilege, and returns an objections framework together with a compliance plan.

**Link it to the matter.** An inbound item may or may not rise to a matter of its own, which is why inbound items have a folder separate from matters. Here the lawyer ties the two together with the `related_matters` field and a cross-link in `matter.md`.

**Review the hold.** The legal-hold skill supports four actions: issue, refresh, release and status report. The lawyer checks status and then decides to refresh.

```
/litigation-legal:legal-hold [slug] --status
/litigation-legal:legal-hold [slug] --refresh
```

The skill writes the notice as a `.docx` and updates the `legal_hold` fields in the portfolio log.

**Update the timeline.**

```
/litigation-legal:chronology [slug]
```

The chronology skill pulls dated events out of the declared document sources and any uploads, de-duplicates them, and tags each one's significance against the theory of the matter.

The triage, the notice and the timeline are all drafts for attorney review, and a lawyer verifies them and makes the decisions.